**The unfinished block is for looking at, not for sending back**

While testing a rulebook generator for board-game designers, a developer logs a reply that stopped early and notices half a rules section in a separate field. His instinct is to append it to the conversation so that Claude remembers where it was.

That field is `incomplete_content`, part of Resumable Messages, a Claude Platform beta with the header `resumption-2026-10-08`. When a response stops at `max_tokens` or the server timeout, this list shows the unfinished block from its start. The item's type is `incomplete_` followed by the block's type, so a text block appears as `incomplete_text`. If the response stopped between blocks, the list is empty.

Appending the item would be a mistake, because items of `incomplete_content` must not be sent back in `messages`. The field is informational only, and his resume logic can ignore it entirely.